**Extracting the ranked IDs from Claude's response**

The reordered document IDs in a re-ranking step arrive as JSON inside Claude's response text, under the key `document_ids`. Python code reads them by passing `result["text"]` to `json.loads`. The `result` value comes from a `chat` helper, called with `stop_sequences` set to a list containing three backticks:

````python
# Get Claude's response and parse the document IDs
result = chat(messages, stop_sequences=["```"])
return json.loads(result["text"])["document_ids"]
````

These lines close `reranker_fn(docs, query_text, k)`, the example function in Claude Academy's "Claude with Amazon Bedrock" course that reorders search results by relevance.